The comparison table of the estate-and-tax-brief skill, in Anthropic's Claude for Financial Advisors plugin, sets what an estate plan intends beside what accounts actually show, and it never leaves an unknown cell blank or guesses at it. An intended owner or beneficiary that the plan didn't supply reads "— pending estate documents". An actual titling or beneficiary that no system returned reads "— pending [system]". On a row with either side pending, the Match? column reads "can't compare — [the side that's missing]", never "Yes" or "No".